**I work in finance, and a vendor's tool bills Claude usage to our organization. Where do I review it, and can I shut it off myself?**

You can if you have the Admin or Billing role in your Claude organization. That arrangement is Linked billing, part of the Claude Platform OAuth beta, and you manage it on the Linked platforms page of the Claude Console: https://platform.claude.com/keys/linked-platforms. The page shows what the app has cost this month. To limit its monthly spend, click the app, then **Set spend cap** or **Edit spend cap**. To disconnect it, click the app, then **Unlink**, and confirm in the dialog box.